**Sentry autofix without webhooks: possible?**

Yes. By default, the Sentry autofix quickstart in `anthropics/claude-quickstarts` starts a Claude Managed Agents session when Sentry posts a signed webhook about a newly created issue. Its `CLAUDE.md` offers a schedule as an alternative: a Managed Agents scheduled deployment that runs `search_issues` each hour, looking for new unresolved Sentry issues.

For details, the file points to the scheduled deployments material under `/claude-api`, the command that loads the Managed Agents API reference. Like the quickstart's other extensions, the scheduled approach is meant to be offered only after the base fix loop works.